**Claude-SearchBot**

Claude-SearchBot is the Anthropic robot that navigates the web to improve the quality of search results for users. It analyzes online content specifically to make search responses more relevant and accurate. Disabling Claude-SearchBot on a site prevents Anthropic's system from indexing that site's content for search optimization, which may reduce the site's visibility and accuracy in user search results.